An engineer at a warehouse-inventory startup is sketching the states for an agent dashboard. She has handed tool-call decisions to the server and wants to know how many results her interface has to represent.

Under the `auto` permission policy of Claude Managed Agents (beta), where the server evaluates each call before it runs, there are three:

- **Allowed.** The server determines that the call is safe and allows it, just as the `always_allow` policy would.
- **Denied.** The server evaluates the call as high-risk and refuses it.
- **Paused.** The server reaches no determination, so the call waits for your approval, as it does under `always_ask`.

Her dashboard can read the result from the `evaluated_permission` field on the tool use event, which holds `"allow"`, `"deny"` or `"ask"`. Calls marked `"ask"` are the ones it answers, by sending a `user.tool_confirmation` event.